# Self-test: custom pages for `claude-api` skill evals and hillclimbs

These questions concern HTML pages written in addition to `report.html`, the report that the skill's builder generates from a flow directory of run files.

**1. Write the policy for the `Content-Security-Policy` meta tag.**

`default-src 'none'; script-src 'unsafe-inline'; style-src 'unsafe-inline'; img-src data:`

It stops embedded content from loading anything over the network. Images are therefore inlined as `data:` URIs.

**2. Does the page need a web server or a hosted font?**

It needs neither. CDN scripts, fonts and images are excluded and nothing is fetched from the network, so with the policy in place the page opens from `file://` and eval data remains on the machine.

**3. A model returned an HTML form and an SVG logo. How is each shown?**

The form goes, attribute-escaped, into the `srcdoc` of an `<iframe>` whose `sandbox` attribute has no `allow-` flags. The logo appears only as an `<img>`.

**4. A `ref` names a symlink located inside the flow directory. May the results page link it?**

No. A path from the data must be a regular file resolving inside the flow directory. Symlinks, `..`, absolute paths and URLs are all refused.

**5. Case A has status-ok reps (repeated attempts) scoring 1 and 0. Case B has one status-ok rep scoring 1. What is the mean?**

A averages 0.5 and B averages 1, so the mean over cases is 0.75, which is the builder's method and matches `report.html`. Pooling all three reps would give about 0.67.

**6. Where do per-case scores come from?**

They come from `trajectory/scores.tsv`, which the builder writes. With no `node` or `bun` to run the builder, they are computed the same way from `results.jsonl`.